**Isn't fallback credit just part of Claude's regular Messages API? I figured putting the token on my retry was all it took.**

The token alone isn't enough, because fallback credit is still in beta. On Claude Platform, a beta header is how a request gets access to experimental features and new model capabilities before they join the standard API, and fallback credit requires one. When you write the retry yourself, send the `fallback-credit-2026-07-01` beta on the first request and again on the retry, along with the refusal's `fallback_credit_token`. The retry on the other model then pays the cache read price for the part of the conversation that the first model read from its cache. The feature covers select models and isn't available with Managed Agents.